# How to define a read-only search worker in Managed Agents (Python)

In the orchestrator pattern, a frontier model plans and writes the answer while cheap worker agents read the web. The Claude Cookbook notebook on this pattern, published July 2, 2026, builds the worker as an ordinary Managed Agents agent (beta `managed-agents-2026-04-01`) with the Python SDK, `anthropic>=2.0.0`.

```python
import anthropic

client = anthropic.Anthropic()
BETAS = ["managed-agents-2026-04-01"]
WORKER_MODEL = "claude-sonnet-5-5"

worker = client.beta.agents.create(
    name="search-worker",
    model=WORKER_MODEL,
    tools=[
        {
            "type": "agent_toolset_20260401",
            "default_config": {"enabled": False},
            "configs": [
                {"name": "web_search", "enabled": True},
                {"name": "web_fetch", "enabled": True},
            ],
        }
    ],
    system=(
        "You are a search worker researching one focused sub-question for "
        "an orchestrator. Use web_search and web_fetch to find the answer. "
        "Be thorough: try multiple query phrasings, follow promising "
        "links, and cross-check facts across sources. Report back with "
        "the specific answer you found and the evidence (URLs, quotes) "
        "that supports it. If you could not find a definitive answer, say "
        "exactly what you did find and what remains uncertain. Always "
        "finish by calling send_to_parent with your report."
    ),
    betas=BETAS,
)
```

**Step 1: switch the toolset off, then opt in.** `default_config` disables every tool, and `configs` turns two back on. The cheap model therefore stays out of bash and the filesystem. This scope doubles as the security boundary, because workers read arbitrary, untrusted pages. An agent exposed to that input should be able to search, fetch and report, and nothing more. The orchestrator that reads the reports gets no tools of its own.

**Step 2: ask for evidence and honesty.** The prompt limits the worker to one sub-question, asks for varied queries and cross-checking, and requires URLs, quotes and a statement of what is still uncertain.

**Step 3: end with a report.** The last action is always `send_to_parent`, a tool the server supplies to workers automatically. That distilled report is all the orchestrator receives. The search results and fetched pages stay in the worker's thread and never cross the orchestrator's context, which is where the pattern's cost advantage comes from.